**The flow as the unit of an eval**

A flow is one of the distinct things a Claude-powered application does, and it sets the boundary of an eval. The rule is "one flow, one eval." An app with six flows therefore corresponds to six separate evals rather than one large combined suite. That count is not a to-do list for the current session, however. The builder creates the eval for the flow that the user asked about and then stops.